Ten thousand bytes is the default cutoff for tool data in local and remote session transcripts from Anthropic's Compliance API, and it can be raised to about 1 MiB per item on request. It is applied separately to every `tool_use` input and every `text` entry within a `tool_result`. In a local transcript, a long file that Claude read through a tool is cut the same way. Alongside the tool data, the transcript holds assistant responses as text output only and user prompts in the form of `text` blocks.